**I turned off Cloud in our Claude Science admin settings, so nothing runs in Anthropic's cloud anymore, right?**

Not quite. On Team and Enterprise plans, turning **Cloud** off in **Organization settings > Claude Science** limits Claude Science's tools to running code in the other places you allow. Claude itself can still run commands in the cloud. A different setting governs that: **Cloud code execution and file creation**, in **Organization settings > Capabilities**.

Leave that second setting on, because without it Claude Science can't run analyses or skills in chats. If you later want members running code in Anthropic's cloud again, **Cloud** also requires **Chat and Cowork unified** to be on.